An insurance quote in Anthropic's example support chatbot is provided by an API, and Claude does the work on either side of that API. Beforehand, Claude gathers details through eligibility questions that change with the customer's responses and passes them along in a request for the quote generation API tool. Afterward, it turns the returned information into a natural response that gives the customer the quote. This tool use sequence is the example's quote generation task.